The profile template in `voice-profile.md`, part of Anthropic's Small Business plugin, records an owner's writing voice in a fixed layout: a heading, Built and Updated lines, eight trait fields, and three closing blocks for characteristic phrases, unused phrases and one real email.

```
## Voice profile — <owner name>
Built:    <date>  ·  Sources: <n> sent emails, <other sources>
Updated:  <date> — <what changed>

Greeting:      <exact form>
Sign-off:      <exact form>
Sentences:     <short/medium/long>, average <n> words
Contractions:  <yes/no>
Exclamations:  <never | rare | frequent>
Ask timing:    <line number where the ask typically lands>
Calls it:      <what they call their own product or service>
Formality:     <description>

Characteristic phrases:
  <phrases they actually use, verbatim>

Never uses:
  <phrases absent from every sample>

Sample, verbatim:
  <one real short email of theirs, as a reference point>
```